**Q: Okta's response has a field called `access_token`. So that's my Claude API credential, right?**

Not yet. Workload Identity Federation (WIF) involves two tokens with the same field name. Okta's `access_token` is a JWT that serves as the identity token, and it is exchanged for a separate Anthropic access token starting with `sk-ant-oat01-`. A Python provider function extracts the Okta one like this:

```python
import os
import httpx2

def fetch_okta_token() -> str:
    response = httpx2.post(
        f"{os.environ['OKTA_ISSUER']}/v1/token",
        data={
            "grant_type": "client_credentials",
            "scope": "anthropic.access",
            "client_assertion_type": "urn:ietf:params:oauth:client-assertion-type:jwt-bearer",
            "client_assertion": build_signed_client_assertion(),
        },
    )
    response.raise_for_status()
    return response.json()["access_token"]
```

It posts with `httpx2.post`, calls `raise_for_status()`, and returns the token string. `build_signed_client_assertion()` represents your RFC 7523 JWT, signed with the Okta app's private key. Pass the function to the Anthropic Python SDK as `identity_token_provider`.